Ten points for labels and twelve points for titles are the smallest text sizes a chart should use under one of Anthropic's plugin skills. Both figures, 10pt and 12pt, are minimums, so larger text also satisfies them. They come from the general accessibility guidance of the data-visualization skill in the Data Analyst plugin, published in the GitHub repository anthropics/knowledge-work-plugins.